**Can expired Claude Enterprise chats be restored?**

*Q: Help! A conversation I needed aged out under our company's retention setting in Claude Enterprise. Can our admin pull it back somehow?*

A: No. On a Claude Enterprise plan, data that is past its custom retention period, meaning the length of time your organization chose for storing chats and projects, is permanently deleted and cannot be recovered. The same holds for expired projects and for artifacts inside deleted chats or projects. For the future, ask your Primary Owner or Owner which periods are set. A chat's period runs from its last message, and a project's period runs from its last update.